**Documentation says one thing, the method says another**

While speeding up a Claude API application, a developer may notice that a particular latency method runs against the general advice on a Claude documentation page. Neither side wins automatically. The mismatch should be said openly, and the choice between them goes to a test of the actual workload, which is the eval.